# Design note: four decisions behind issuer validation in MCP authorization

SEP-2468 (created 2026-03-25, Final) brought the RFC 9207 `iss` parameter, which identifies the issuing authorization server, to Model Context Protocol (MCP) authorization responses. These are the decisions as accepted; the current MCP specification holds the authoritative requirements.

**Why borrow `iss`?** OpenID Connect and JWT-based token validation already rely on the value. Reusing it draws on tooling and knowledge the ecosystem has, keeps MCP free of its own security mechanisms, and gives deployments something clear to audit. MCP-specific issuer binding fields were considered and turned down.

**Why not one `redirect_uri` per issuer?** Client ID Metadata Documents, the recommended way to register, are static and cannot enumerate all issuers, which rules the approach out there. Dynamic Client Registration could support it, but at high operational cost, and its drawbacks make it undesirable to depend on for security. RFC 9207 works uniformly across registration approaches.

**Why are clients held to MUST and servers to SHOULD?** Not every authorization server sends the parameter. Clients therefore must validate `iss` if it arrives, and servers supporting MCP scenarios should send it. A later SEP or release may make sending mandatory.

**Why accept a matching `iss` that the server never advertised?** When metadata lacks `authorization_response_iss_parameter_supported`, the client still compares instead of discarding. Its recorded issuer always originates in a metadata document it validated per RFC 8414 §3.3, so the comparison has a trustworthy reference, and mismatches are always rejected. Authorization servers frequently begin emitting `iss` ahead of updating their metadata. Discarding during that gap would turn away legitimate flows and add no protection.